**I organize everything in Todoist by project. I assume the Todoist plugin for Claude has project-level tools too, not only task ones?**

It does. The Todoist plugin's listing in the Claude marketplace includes six project tools: `add-projects`, `find-projects`, `update-projects`, `project-management`, `project-move` and `find-project-collaborators`. That makes the project group slightly larger than the task group, which has five tools. Going by the names, projects have add, find and update tools, while `project-management` and `project-move` start with the word "project" instead of a verb. The remaining one, `find-project-collaborators`, is the only tool on the Todoist list with collaborators in its name.